`claude logout` followed by `claude login` removes the API credit option from Claude Code for Pro, Max, and Ultra subscribers. That option is the prompt to continue with API credits, billed at standard API rates, after plan limits are reached. Run both commands in the terminal:

```
claude logout
claude login
```

During login, authenticate with Pro, Max, or Ultra plan credentials only and add no Claude Console credentials. Claude Code then uses just the plan allocation and stops prompting for API credits at the limits.